Rafael is a backend developer who copied a schedule from another job runner, full of `MON` and `?`, and wants Claude Code to repeat a prompt on that timetable within his session.

The tool Claude uses to schedule session tasks is `CronCreate`, and it accepts standard 5-field cron expressions in this order:

```text
minute hour day-of-month month day-of-week
```

Every field supports the same five forms:

* wildcards: `*`
* single values: `5`
* steps: `*/15`
* ranges: `1-5`
* comma-separated lists: `1,15,30`

Extended syntax like `L`, `W` and `?` is not supported, and neither are name aliases such as `MON` or `JAN`. Rafael has to rewrite his schedule with numbers and wildcards. Weekdays at 9am local time become `0 9 * * 1-5`, with a numeric range standing in for the day names.